Luis is a bookkeeper for small restaurants. He has heard that giving away something useful brings in subscribers, but he cannot decide between a short guide and a one-page list of month-end tasks, and he has not worked out how people would receive it.

The giveaway he has in mind is called a lead magnet, and the `ebook-lead-magnet-builder` skill handles it. The skill belongs to the Email List Growth - Automations.app plugin in the Claude marketplace. According to the listing, it chooses and drafts a lead magnet such as an ebook, checklist, template, calculator, swipe file or mini email course, and it plans signup and delivery.

Despite its name, the skill is not limited to ebooks, so both of Luis's ideas are in range. It covers the choice, the draft and the plan for getting it to subscribers. The plugin installs through "Add to Claude".